**Canned filler replies from a Claude apps gateway**

When every reply from a Claude apps gateway is filler text that opens by announcing it is canned, no model is being called. Two other signs confirm it: `inference` audit events carry `load_test: true`, and the boot log holds the warning `load_test_mode is on`. In this state provider requests are still built and signed, then thrown away instead of sent. The behavior exists for load testing and must never be enabled on a gateway serving developers. It's controlled by the `load_test_mode` block in `gateway.yaml`, available with Claude Code v2.1.282 or later on the gateway server.